**Questions to ask when all of a customer's tokens fail at once**

Did either side unlink? Was the workspace where the tokens run archived? Did the app revoke one of the tokens at the revocation endpoint? Did any process resend a refresh token more than 30 seconds after a refresh replaced it? Did the customer approve different scopes for the same user profile, and did the app exchange that code, so that a new connection replaced the old one? A yes to any of these explains the failure, because each event revokes the tokens of a Claude Platform OAuth (beta) `billing:attribution` connection, the current access token included.